**Q: Our agent reads Linked billing status responses. If it meets a value it has never seen, should it assume that the customer disconnected?**

No. An unfamiliar value doesn't tell you whether the customer is linked. Two rules apply in Linked billing:

* If `connection_status` is `null`, or its `type` is one that your code doesn't recognize, record the link state as unknown, neither linked nor unlinked.
* If `last_revoked_reason.type` is unrecognized, handle it as `other`.

The fallbacks differ, so give each field its own default. Claude Platform OAuth, which includes Linked billing, is a Beta Service whose endpoints, parameters, and behavior can change, so build both fallbacks into the agent from the start.